Prompt caching and batch processing can be used together on the Claude API, and the 50% batch discount covers cache reads and cache writes. Cache hits inside a concurrent batch, however, are best-effort. A request in the batch is not guaranteed to read a shared prompt prefix from the cache, so cost estimates should not assume that every request will hit.